**I keep putting my Google Ads conversions next to my GA4 conversions and I don't know what to line up. Does the Attribution PPC & Organic - Automations.app plugin for Claude have anything for that?**

It does. The skill is `attribution-ads-ga4`, and it is meant for use when Google Ads versus GA4 (Google Analytics 4) is the primary task. Its listing in the Claude marketplace names what it compares: the conversion action, the event, the counting method, the interaction-date and conversion-date columns, attribution eligibility, and modeled inclusion. Like the other skills among the 16 in Attribution PPC & Organic - Automations.app, `attribution-ads-ga4` is read-only.